# Decision guide: is a runtime check a finding in anthropic-sdk-csharp?

`REVIEW.md` in anthropics/anthropic-sdk-csharp, the official Anthropic SDK for C#, tells reviewers how to treat validation. These questions lead to its verdict.

**Does the code duplicate the API or alter the request?** A client-side copy of validation that the API does is Important. So is code that validates, reorders, defaults or drops part of a request the caller built.

**Does the PR add a check?** A new runtime check of an API response, including a model's tool input, is Important where the code could go on without it. The same holds for a new runtime type check of input the caller's types cover, even in a language that doesn't enforce them. A clearer error for a value that would fail anyway does not justify it, nor does being more idiomatic or more robust.

**Is the added check exempt?** Four cases are:

- a null check on an optional value
- a value that decides a security or permission question
- a tool runner parsing a model's tool input into the tool's declared type
- reading into an error body that may not be an object, where that read would otherwise throw, though the fields it reads still pass through as-is

**Is a check missing instead?** A missing response check, a missing type check of input the caller's types cover, and missing client-side validation go unreported, and a reviewer does not suggest one as an idiom or for robustness. Only two exceptions apply here: the security or permission value and the error-body read described above.

**Is the concern self-inflicted?** What an application can do to its own process, credentials or telemetry is not reported.